The `sandbox` property in Claude Code settings applies only to the `Bash` tool. It does not apply to other tools, such as Read, Write, WebSearch, WebFetch or MCPs, and it does not apply to hooks or internal commands either. This limit on the property's scope is listed among the tips in the README of the `examples/settings` folder in the anthropics/claude-code GitHub repository.